The spory skill in the Lawtern plugin for Claude supports litigation and proceedings before authorities under Polish law. Its listed tasks include analysing a statement of claim or pleading, assessing the chances of a case, and working on a response to a claim, a reply, an objection, an appeal or a statement of claim. It also covers case-file chronologies, including for criminal files. Lawtern's listing states that answers are informational and are not legal advice.